# Baseline and v1 side by side: single-agent-loop-kit's support desk

The support-desk example in Anthropic's repository anthropics/single-agent-loop-kit records two variants of one system. The baseline is the system as it started. The variant v1 folds the returns subagent into the main agent, so that returns work no longer goes to a separate agent.

| Aspect | Baseline | v1 |
| --- | --- | --- |
| Returns handling | A returns subagent | The main agent, with a returns skill loaded on demand |
| Returns route and router rules | Present | Removed |
| Records | `results/baseline/`: 24 graded rows and 24 traces | `results/v1/`: the same, plus `change.md` |

Three tools are named in the fold. After it, `get_order`, `check_return_eligibility` and `create_return` are all called by the main agent. The check on whether a return is eligible is also enforced within the `create_return` tool. The router's role widened as well: in v1 it is permitted to give answers and to call tools on its own.

The run took place on 2026-10-08, with two reps per variant. For v1, the work lived on a branch named `fold-returns`, the model setting was `KIT_MODEL=claude-opus-5`, the flag was `--reps 2`, and the baseline served as the point of comparison. Scoring covered the twelve tasks that the eval had then, t01 to t12, although the eval has since grown to nineteen.

Two edits were made to the records afterwards. The fictional retailer's name was replaced with Tamberwick Home throughout, including in the results, traces and diff. The measured results and the findings drawn from them were also removed from the write-up and from `plan/PLAN.md`. Nothing else in the records was changed, and nothing was rerun.